**I noticed Remote Control dropped when I ran `/resume` on a session I'd shared. I'm guessing that's deliberate?**

It is. In Claude Code 2.1.325, Remote Control was changed so that `/resume` and `/teleport` disconnect first if the connected session has a share link. They also disconnect when Claude Code cannot check whether a share link exists, so you may see it even on a session you never shared. Getting the connection back takes one step: run `/remote-control` to connect again.